# What the MCP Inspector container image contains

The MCP Inspector, a tool for connecting to Model Context Protocol servers, ships as a container image on GitHub Container Registry. The image is `ghcr.io/modelcontextprotocol/inspector`, built for `linux/amd64` and `linux/arm64`. The basic way to start it is:

```bash
docker run --rm -p 127.0.0.1:6274:6274 ghcr.io/modelcontextprotocol/inspector
```

**Mode and user.** With no further arguments the container starts in `--web` mode, listening on `0.0.0.0:6274`, and browser auto-open is turned off. The process runs as the non-root `node` user, uid `1000`, and that user cannot modify the installed package.

**Entrypoint.** The entrypoint is `tini`. A stdio server is a process that the Inspector spawns, and those launched through `npx` leave processes behind; `tini` reaps them and forwards signals. For that reason `docker run --init` is not needed. Add `--init` only if you override the entrypoint.

**Binding.** A container is reachable through `-p` only when it binds the wildcard address, so the image sets `DANGEROUSLY_BIND_ALL_INTERFACES=true`. The variable applies to the container's interfaces and does not cover the host's. On the host side, the `127.0.0.1:` prefix restricts the published port to loopback, and every published port must keep it. A bare `-p 6274:6274` publishes on every host interface, which puts a backend that spawns processes, along with the page that discloses its token, on your local network.

**Session token.** The Inspector's session token appears in the container logs, where you can read it. To choose the value yourself, pin it with `-e MCP_INSPECTOR_API_TOKEN=<value>`.